**How do I find out precisely how many tokens my prompt uses on Claude? Can I count once and reuse the number for any model?**

Use token counting, and run it with the specific model you plan to send the prompt to. Reusing one count across models is unreliable because tokenization, the encoding of text into tokens, differs between them. Claude 4.7 and later models and Claude Mythos Preview have a newer tokenizer that produces approximately 30 percent more tokens for the same text than earlier models. A count taken on an earlier model would therefore understate the total on Claude 4.7. If you switch models, count again with the new one.